MCP servers link a Claude Managed Agents agent to third-party services, GitHub, Linear and Slack among them. Each server implies a credential that has to be ready at session kickoff; the Linear MCP server, for instance, needs a Linear API token. Custom tools serve a narrower purpose. Defined by a name, a description and an input schema, they are meant only for calls that the developer's own app must answer with its own handler code.